Team and enterprise admins who want to define an allowlist of channel plugins for Claude Code have had a managed setting for it since version 2.1.84, named `allowedChannelPlugins`. Blocking was tightened in the following release, 2.1.85: Claude Code stopped letting users install or enable plugins that organization policy blocks, and it hid them from marketplace views. The policy in question is the one set in `managed-settings.json`.